**Three ways to run `ant apply`**

`ant apply`, which syncs Managed Agents resource files through Anthropic's `ant` CLI (2.18.0 or later), behaves according to its arguments:

```sh
ant apply --dry-run -v agents/summarizer.md environments/cloud.yaml
ant apply agents/summarizer.md environments/cloud.yaml
ant apply
```

The first form prints the plan with every field and changes nothing. The second prints the plan and asks (y)es / (n)o / (d)etails, a prompt that needs a terminal. The third reconciles every file that the lock file `claude-lock.json` already tracks. Without a terminal, the command prints the plan and exits unless `--yes` is given.